**Standard profile for Claude Desktop on 3P: which keys, what values?**

The Standard security profile for Claude Desktop on third-party (3P), the example configuration recommended for most enterprise deployments, sets four keys:

| Key | Value |
| - | - |
| `deploymentOrganizationUuid` | `<your-org-uuid>` |
| `autoUpdaterEnforcementHours` | `24` |
| `isDesktopExtensionSignatureRequired` | `true` |
| `otlpEndpoint` | `<your-collector>` |

Replace `<your-org-uuid>` with your organization's UUID and `<your-collector>` with your organization's OTLP collector. The profile is an example to adapt and is not a built-in preset, so you set these keys yourself and add the inference-provider keys for your cloud alongside them.